External Storage is the Claude Platform Admin API's name for a bucket used as customer-owned storage, and it gives the `external_storage` prefix to two organization webhook events (beta). `external_storage.failed` is sent when a bucket fails Anthropic's daily check. `external_storage.recovered` is sent when the bucket passes a check again after that failure event. Your Claude API organization needs organization webhooks turned on to receive either; one that has only customer-owned storage requests access from its Anthropic account team.